The `/sprint-planning` skill in Anthropic's product-management plugin (repository anthropics/knowledge-work-plugins) lays out the sprint backlog as a table with three priorities. P0 means must ship, P1 means should ship and P2 means stretch. Every row also carries an estimate in points, an owner and dependencies:

```markdown
| Priority | Item | Estimate | Owner | Dependencies |
|---|---|---|---|---|
| P0 | [Must ship] | [X] pts | [Person] | [None / Blocked by X] |
| P1 | [Should ship] | [X] pts | [Person] | [None] |
| P2 | [Stretch] | [X] pts | [Person] | [None] |
```